`params` on a batch `Request` in the Anthropic Python SDK holds that entry's own Messages API parameters, such as `model`, `max_tokens` and `messages`. Because they are set per request, one call to the Claude API's asynchronous Message Batches API can carry unrelated prompts side by side.

```python
client.messages.batches.create(requests=[
    Request(custom_id="request-1", params=MessageCreateParamsNonStreaming(
        model="claude-opus-5-6", max_tokens=16000,
        messages=[{"role": "user", "content": "Summarize climate change impacts"}])),
    Request(custom_id="request-2", params=MessageCreateParamsNonStreaming(
        model="claude-opus-5-6", max_tokens=16000,
        messages=[{"role": "user", "content": "Explain quantum computing basics"}])),
])
```